Claude may appear to ignore a Slack channel's settings even though the Claude Tag API (beta, Claude Enterprise organizations only) reports them as applying. One possible reason is that Claude is using nothing but the organization-wide values set in claude.ai, known as the Slack defaults. That can happen regardless of the API response when the channel is shared across workspaces in an Enterprise Grid, so auditors should check whether a puzzling channel is shared.